Every feature of a theater ticketing app that uses Claude repeats the same four chores. Seat suggestions, show blurbs and refund replies each write a log line, try again under the team's own rules, annotate the outgoing request, and pass a declined request to another model. The copies have drifted apart.

These chores are cross-cutting concerns, meaning work that applies across many calls instead of belonging to one feature. Middleware in the Anthropic SDK is meant for them. It is a hook that runs code before the HTTP client sends a request and after the response is received, and its uses include logging, custom retries, request annotation, and a fallback model for declined requests.

For the last chore, the SDK includes a refusal-fallback middleware. When Claude declines a request sent through `client.beta.messages` (Python spelling) with `stop_reason: "refusal"`, it automatically resends the request to a fallback model.